A local MCP server that appears in your `allowedMcpServers` list can still be refused by `claude mcp add` in Claude Code. This can occur while **Allow local MCP servers** is off, on a computer whose managed settings name your organization, since `claude mcp` commands can ignore that list in your Enterprise Admin Console JSON there. Such commands may also rely on a stale stored copy of the settings. To have them download the settings first, put `enforceAnthropicSignIn` in the computer's managed settings, except on computers that also run Claude Desktop on your provider.